**Q: We have two CRMs connected. When the estate brief creates follow-up tasks, which one gets them, and do I have to accept the whole list?**

You can approve all of the drafted tasks, some of them, or edited versions, and the estate-and-tax-brief skill in Anthropic's Claude for Financial Advisors plugin tells Claude to create only what you approve. Every CRM write pauses for advisor approval, so Claude should never create a task you haven't seen and confirmed. The tasks go into the CRM that Step 1, the recap of what happened since the last meeting, read from. With more than one CRM connected, that means the one you named as book of record. Afterward, Claude confirms back with a short summary of what was written.